Two kinds of Claude API workload have little to gain from more prompt caching: one whose requests consist mostly of content sent only once, and one that already gets good cache coverage. Content that differs on every request has no chance of being served from the cache. Telling whether an application falls into either group takes two inputs: a reading of the code that builds requests, which separates shared input from per-request payload, and the measured token volume in `uncached_input_tokens`. Together they produce an honest estimate of the maximum caching savings.